Dr. Lindqvist leads a materials-science software group and wants a model meant for very ambitious scientific and coding work. Her developer sees three similar names and asks how they differ.

They are the Fable values of the `model` parameter in the Claude Messages API, and each has its own description:

- `claude-fable-5-2` is built for the most ambitious work in coding, enterprise workflows and the sciences.
- `claude-fable-5-1` offers frontier intelligence for ambitious tasks across coding, scientific discovery and enterprise workflows.
- `claude-fable-5` is the next generation of intelligence for the hardest knowledge work and coding problems.

The group's mix of science and code fits the description of `claude-fable-5-2`, so the developer puts that value in the request to `POST /v1/messages`.

```json
{
  "model": "claude-fable-5-2",
  "max_tokens": 2048,
  "messages": [{"role": "user", "content": "Design the simulation pipeline."}]
}
```